Eight minutes into a request, an accounting software developer assumes that something has hung. She had asked Claude Fable 5, at a higher effort setting, to study her code, build a reconciliation module and test its own work.

A wait of that length is expected. Claude Fable 5 takes longer turns by default. At higher settings of effort, the control that trades intelligence against latency and cost, a single request on a hard task can run for many minutes. This is especially so when the task involves gathering context, building and self-verifying, and her request involved all three. Autonomous runs go further and can extend for hours.

Turn length is one of the largest shifts that teams encounter when adjusting to Claude Fable 5. If a task completes but takes longer than necessary, she can reduce effort.